**Our Security posture check has run for months, and a new organization was just linked. Does its "first run" date from when the job launched?**

It doesn't; the first run is tracked per organization. In the daily check against the Compliance API's Security posture endpoint, keep a list of the organizations that return a 200 and save, for each one, the `evaluated_at` of its first 200. That value is the organization's first run, so the new organization gets its own when the endpoint first answers it with a 200.

A 404 sets nothing. The endpoint returns 404 on every run for an organization that it does not serve, and that organization counts as not read on the run.